**Migration note: taking an advisor from the Messages API to Claude Managed Agents**

When a team moves an agent from direct Messages API calls to Claude Managed Agents, the advisor idea carries over but the configuration does not. In both products, a quicker and less expensive executor model does the task and writes most of the tokens, and it can ask a more intelligent advisor model for a plan or a course correction while generation is under way.

*Before the move.* On the Messages API, the advisor is a beta tool. A request needs the beta header `advisor-tool-2026-03-01` and an entry in `tools` of type `advisor_20260301`. The top-level `model` names the executor, and the `model` inside the tool entry names the advisor. With the Python SDK, the call goes through the beta namespace:

```python
client = anthropic.Anthropic()

response = client.beta.messages.create(
    model="claude-sonnet-5",
    max_tokens=16000,
    betas=["advisor-tool-2026-03-01"],
    tools=[
        {
            "type": "advisor_20260301",
            "name": "advisor",
            "model": "claude-opus-5-6",
        }
    ],
    messages=[
        {
            "role": "user",
            "content": "Build a concurrent worker pool in Go with graceful shutdown.",
        }
    ],
)
```

Here `claude-sonnet-5` executes and `claude-opus-5-6` advises.

*After the move.* Managed Agents does not take the advisor as a `tools` entry. You set `advisor` inside the agent's `multiagent` block instead.

*What gets lost.* The Messages API tool definition accepts `max_uses`, which limits how many advisor calls a turn may make, and `max_tokens`, which limits the advisor's output per call. Managed Agents has neither option for its advisor. If your Messages API code sets either one on the advisor tool, record it as a setting with no counterpart in the `multiagent` block before you port the agent.